Roughly 65% of Anthropic's pull requests were being opened by @Claude in Slack, by the company's own account, after a year of running on it. In Anthropic's words: "Anthropic has run on @Claude in Slack for the past year. It now opens roughly 65% of our pull requests". The statement appears on the page for an on-demand webinar about Claude Tag, which is titled "How Anthropic works with Claude Tag in Slack".